Ravi is a platform engineer whose developers hand tasks to Claude Code without running them on their laptops. He asks whose computer actually executes the shell commands and edits the files, and whether it could be one of his own servers.

These are Claude Code cloud sessions. By default, a cloud session's shell commands and file edits are carried out in virtual machines that Anthropic manages.

The alternative is a self-hosted environment. When Ravi's organization routes a session to one, that session runs on infrastructure the organization controls.

He should not read self-hosting as total isolation. Part of the data stays on the organization's machines, and some still goes to Anthropic. A self-hosted environment changes where the session runs, and Ravi checks what remains on his infrastructure and what is sent before he describes the setup to his developers.